**IntelliSense lists `Definition` and `Run` on `BetaRunnableTool`. What goes in each?**

`Definition` describes the tool and `Run` does the work. In Anthropic's C# SDK, `BetaRunnableTool` defines a tool for the beta tool runner, which executes tools automatically. `Definition` carries the tool's JSON schema, and `Run` is a delegate invoked when Claude calls the tool:

```csharp
var getWeatherTool = new BetaRunnableTool
{
    Name = "get_weather",
    Definition = new BetaTool
    {
        Name = "get_weather",
        Description = "Get the current weather in a given location.",
        InputSchema = new InputSchema
        {
            Properties = new Dictionary<string, JsonElement>
            {
                ["location"] = JsonSerializer.SerializeToElement(
                    new { type = "string", description = "The city and state, e.g. San Francisco, CA" }
                ),
            },
            Required = ["location"],
        },
    },
    Run = (toolUse, _) =>
    {
        var location = toolUse.Input["location"].GetString();
        return Task.FromResult<BetaToolResultBlockParamContent>(
            $"Weather in {location}: 20°C, sunny"
        );
    },
};
```

The schema sits in `InputSchema`, an alias for `Anthropic.Models.Beta.Messages.InputSchema`, and the delegate reads Claude's arguments from `toolUse.Input`.